Curious about a low score, the developer of a tabletop-game narrator on the Claude API tells the agent session that has been rewriting its prompt to "just peek" at the grader's comments on a reserved case and paste a line or two into the results page.

In an eval hillclimb on Claude Platform, where that session proposes a change each round, three kinds of file from the test split (the held-out cases) are off limits to it:

- transcripts of the runs
- artifacts the runs produced
- judge explanations, the grader's reasoning

The session never opens, quotes or embeds any of them, because it must not see held-out content. On a results page beyond `report.html`, a link to the file takes the place of its contents, so the grader's comments appear there only as a link.